Following an onboarding note written by a former teammate, Hana opens Claude Code's editor menu and looks for Windsurf. The name is not in the list, and she starts to suspect that her editor has been dropped.

The entry is still there under a different label. Claude Code 2.1.162 (June 3, 2026) renamed Windsurf to Devin Desktop, following the editor's rebrand. The new name appears in three places: the `/ide` menu, `/terminal-setup` and `/scroll-speed`.

Hana runs `/ide` again and looks for Devin Desktop. When the note later tells her to run `/terminal-setup` or `/scroll-speed`, she expects the same name there. She also edits the note so that the next new hire on version 2.1.162 or later searches for Devin Desktop instead of Windsurf.